**My periods are 45 minutes. I expect the phases would add up to around 40, leaving slack for passing out papers. Correct?**

Not under this skill. The `k12-lesson-plan-creation` skill for Claude for Teachers requires a lesson's phases to sum to exactly the stated period, so a 45-minute class gets phases totaling 45 minutes. The time for handing out, regrouping and collecting is counted inside the minutes of the phase that causes it, at a pace real students of that grade manage. In the skill's words, "transition time lives inside the phases, never as invisible buffer." A phase that opens with distributing a worksheet already includes that step in its minutes.